**Logs, resource usage, artifacts and tests for a job**

A job in a CI/CD pipeline has logs, resource usage, artifacts and tests, and Claude has a tool named for each: `get_job_logs`, `get_job_resource_usage`, `list_job_artifacts` and `list_job_tests`. A fifth tool, `get_job`, is named for the job itself. These five job-level tools are part of the CircleCI connector on the Claude marketplace, which runs on the CircleCI MCP Server.